**Turning an image into Pydantic objects with Claude and LlamaIndex**

Free-text descriptions are not always enough, and a Python developer may want typed fields extracted from a screenshot. For that job, the March 2024 Claude Cookbook LlamaIndex multi-modal example brings in two classes. One is the Anthropic multi-modal LLM that looks at the image, and the other is a program that yields output matching a Pydantic schema:

```python
from llama_index.core.program import MultiModalLLMCompletionProgram
from llama_index.multi_modal_llms.anthropic import AnthropicMultiModal
```

The LLM is `AnthropicMultiModal`, and the multi-modal Pydantic program that uses it is `MultiModalLLMCompletionProgram`.